Two designers at an online plant nursery disagree about checkout. Aisha wants everything on one page, Rafael wants separate steps, and Thursday's review will go in circles if people have to imagine the difference.

Claude Design can put both ideas in front of the reviewers. The method is to ask for each approach on its own artboard, the frame on the design canvas that holds a screen. Aisha could write:

```text
Create two versions of this checkout flow on separate artboards, one single-page and one multi-step, so I can compare them in a design review.
```

With the alternatives on separate artboards, she, Rafael and the reviewers can compare them side by side. The same approach works for three options, such as a profile page that is card-based, has a left sidebar, or uses top tab navigation.